Software teams of 3 to 15 people that work with more than one AI tool are the audience for a connector in the Claude marketplace that keeps a single memory for the whole team. Claude, Claude Code and the team's other AI assistants all draw on that one shared memory. The connector is named KoalaFix, and it can be added to Claude from its marketplace page.